**Using skills, commands, and agents kept outside your project**

Skills (folders with a `SKILL.md` of instructions), command files, and agents sometimes live in a directory that isn't part of the project you're working in. Claude Code can load that directory's `.claude/skills/`, `.claude/commands/`, and `.claude/agents/` for the session once you add it, either at launch with `--add-dir` or at the prompt with `/add-dir`. If nothing appears, check the conditions. The `project` setting source has to be on, as it is by default, and bare mode, `--safe-mode`, or a `strictPluginOnlyCustomization` policy each limit what gets loaded.